Bugs keep turning up in the home-made Claude client behind a chess-coaching site. A misspelled field name slipped through unnoticed, one stalled request hung a page, and students wait for a whole game review to finish before seeing any text.

Anthropic's official SDKs for the Claude API cover each of these chores. Type-safe request and response handling addresses mistakes in request shape. Request timeouts and connection management deal with calls that stall, while built-in retry logic and error handling replace the site's own loops. Streaming support suits the long game reviews.

The SDKs also take over authentication and request formatting, including the authentication, `anthropic-version` and `content-type` headers. After replacing the custom client, the developer has one header left to consider: if the site uses a Developer API key scoped to the organization, it passes `anthropic-workspace-id` itself.